**We have a mix of Linux and macOS servers. What happens to Claude Desktop SSH sessions on machines I haven't prepared once I turn on `sshHostProgramsPreinstalled`?**

That key makes Claude Desktop run preinstalled copies of its remote server and Claude Code instead of uploading them, and it refuses two kinds of host. Anything that isn't Linux is refused, which covers your macOS servers. A Linux host is refused as well if it has no version that Claude Desktop accepts.

Running work isn't stopped: a remote server already active on a refused host continues, along with the work under it. However, a device with the key on can't connect to that server, so plan for this before you enable the key.